**Running an agent without user or project settings**

The Agent SDK drives the Claude Code runtime, and Claude Code has settings at the user level and at the project level. When a Python script or notebook should stand on its own and leave both kinds of settings unloaded, pass an empty list for one option in `ClaudeAgentOptions`. That option is `setting_sources`:

```python
options = ClaudeAgentOptions(
    permission_mode="acceptEdits",
    max_turns=40,
    setting_sources=[],
)
```